To keep a long warehouse planning conversation small, a developer trims the oldest entries from the history before each request. One of those old entries is Claude's call to a route simulation that is still working in the background.

The trimmer has to respect the rules for async tools on the Claude API, where a slow custom tool call gets a running result first and late results afterward. Two cases apply:

- As long as the call is running, the call and every one of its results stay in `messages`.
- Once the call has ended, the call and its first result stay for as long as `messages` contain a later result of that call.

So the simulation's `tool_use` block and all its results are protected until it finishes. After that, if the final route remains in the history as a late result, the original call and its first running result remain as well.